**How Claude's Microsoft 365 connector handles work and school accounts**

The Microsoft 365 connector is an integration hosted by Anthropic that gives Claude access to Outlook, SharePoint, OneDrive and Teams. It works through user-delegated permissions, meaning that Claude acts with the access of the person who connected. All Claude plans include it: Free, Pro, Max, Ultra, Team and Enterprise. Anthropic has been through Microsoft's publisher verification process, which confirms its organizational identity by associating its verified Microsoft Partner Network account with the connector's applications.

With a work or school account, the connector is a secure proxy. Original documents, emails and files remain in the organization's tenant. Data is fetched on demand while a query is active, and file content isn't cached. One exception exists: for some files and email attachments, Claude can request the original through the connector and save a copy outside Microsoft 365, either in the cloud environment or on the computer where Claude is running. That capability is rolling out gradually, and not every organization has it.

Credential handling is divided among components. Anthropic's backend infrastructure encrypts and manages the credentials, while the MCP (Model Context Protocol) server neither stores nor manages them. Access to the Microsoft Graph API relies on an On-Behalf-Of token exchange, which Microsoft's Azure SDK performs and caches separately for each user.

Two prerequisites hold for work or school accounts on every plan, Free included. The Microsoft 365 account has to be tied to a Microsoft Entra tenant, and a Microsoft Entra Global Administrator has to complete a one-time consent process. Nobody in the tenant can connect until that consent is in place.